Before approving a refactor of a screenwriting feedback tool, a reviewer asks whether swapping the per-block reuse markers for one request-wide setting will change the bill, let very short prompts be stored, or loosen the rules on order.

It changes none of these. In Claude's prompt caching, automatic caching (a top-level `cache_control` field on a Messages API request) runs on the same infrastructure as explicit cache breakpoints (`cache_control` on content blocks). Four things apply equally to both:

- Pricing for cache writes and reads.
- Minimum token thresholds.
- Context ordering: the prefix covers `tools`, `system`, then `messages`.
- The 20-block lookback window, meaning that at most 20 positions per breakpoint are checked for an earlier cache entry.

What differs is placement, since the system picks the last cacheable block. Amazon Bedrock (`bedrock-runtime`) accepts only the explicit form.